A contract-review tool that sends the same lengthy reference text ahead of every question waits for the Claude API to process that text before any output appears. If later calls can skip that reprocessing, the first token arrives sooner, and the more of the prompt is skipped, the more time is recovered. Long prompts therefore stand to gain a lot, though the actual seconds depend on the model, workload, traffic and network. The feature that lowers time to first token (TTFT) this way is prompt caching.